Length checks on strings belong in application code when working with Claude structured outputs, for JSON outputs and strict tools (`strict: true`) alike. If a database column holds 200 characters, measure the returned summary before inserting it, even when the schema says:

```json
{ "type": "string", "maxLength": 200 }
```

The absence of a 400 error here is not a sign of enforcement. The Claude API accepts the keywords `minLength` and `maxLength` and leaves them unenforced. Claude 5.5 and earlier models have some rules that differ.